Priya's script wakes up on a timer and has nothing to work with except the current time, yet she needs to count the messages that her recruiting team hasn't read. She is building on the email-agent demo in Anthropic's claude-agent-sdk-demos repository, where such scripts are called listeners: TypeScript files whose `handler` runs on an event. A `scheduled_time` handler isn't handed an email, but a listener can query the mailbox itself. It imports `EmailAPI`, creates an instance and calls `searchEmails` with a Gmail query in `gmailQuery` and a cap in `limit`. The demo's `daily_summary` example does this with `is:unread` and fetches at most 100 emails, so the counts that it derives from the result cover no more than 100 messages.

```typescript
import { EmailAPI } from "../../email-api";

// inside the handler
const api = new EmailAPI();
const unread = await api.searchEmails({
  gmailQuery: "is:unread",
  limit: 100
});
```